`.asResponse()` is a method on `APIPromise`, the promise that most Anthropic TypeScript SDK methods return. It gives you the raw `Response` from `fetch()` and returns as soon as a successful response's headers arrive. The body is left unread, so you can apply your own parsing or streaming logic.

```typescript
const response = await client.messages
  .create({
    max_tokens: 1024,
    messages: [{ role: "user", content: "Hello, Claude" }],
    model: "claude-opus-5-6"
  })
  .asResponse();
console.log(response.headers.get("X-My-Header"));
```